A marketing director hears that her agency has adopted AI and asks a blunt question: does this just mean reports arrive sooner, or does the work change?

For the media agency Brainlabs, Global CEO Dan Gilbert said the biggest gains from Claude Cowork and its skills were in the depth and consistency of the work. SEO audits became consistent across strategists, and client reporting saw the same shift. "The strategists in the loop spend their hours on judgement, prioritization, and client strategy instead of mechanical assembly," Gilbert said. Anthropic's case study describes the result for clients as a different service, not a faster one, with real-time coverage and expanded capability that wasn't possible before. These are the agency's and the case study's claims about Brainlabs, and they place the change in what strategists spend their time on.